**Q: My `go.mod` says `module claude-quickstart`. Is that the name I import to call Claude from Go?**

No, `claude-quickstart` is the name of your own module. The Anthropic Go SDK has its own module path, `github.com/anthropics/anthropic-sdk-go/v2`, and you type that path twice: once to download the SDK and once to import it.

The Claude API quickstart creates the project first and then fetches the SDK:

```bash
mkdir claude-quickstart && cd claude-quickstart
go mod init claude-quickstart
go get github.com/anthropics/anthropic-sdk-go/v2
```

The `import` block of `main.go` repeats the identical path, including `/v2`:

```go
import (
	"context"
	"fmt"
	"log"

	"github.com/anthropics/anthropic-sdk-go/v2"
)
```

In the code below that block, the package is called `anthropic`, as in `anthropic.NewClient()`.